**`--check config` for the Claude apps gateway**

`--check config` is a flag of `claude gateway` that checks a gateway config file and its policies. It is meant for CI or for use before a deployment, and it requires Claude Code v2.1.334 or later:

```bash
claude gateway --config gateway.yaml --check config
```

No database is needed for the check. The file's secret references must still be satisfied: set each `${VAR}` environment variable it mentions and provide each `${file:/path}` file.